`getCommandClient()` in the Zoom Video SDK for Web must be called after `client.join()`, and the command channel listeners must be registered after it too. The Zoom plugin in Anthropic's knowledge-work-plugins repository explains that the command channel subsystem is not active until a session has been joined. A `command-channel-message` listener added between `client.init()` and `client.join()` will not receive messages. The correct order:

```javascript
await client.join(topic, jwt, userName);
const cmdClient = client.getCommandClient();
client.on('command-channel-status', (status) => { /* ... */ });
client.on('command-channel-message', (payload) => { /* ... */ });
```